**Code review: a history store that rebuilds Claude thinking blocks (Python)**

This function saves an assistant turn from a Claude API response so that it can be sent back later. Here `content` is a list of block dictionaries. A `thinking` block holds Claude's reasoning and comes with a `signature` field.

```python
def save_turn(content):
    kept = []
    for block in content:
        if block["type"] == "redacted_thinking":
            continue
        if block["type"] == "thinking":
            kept.append({"type": "thinking", "thinking": block["thinking"]})
        else:
            kept.append(block)
    return kept
```

**Comment 1.** The rebuilt block has no signature, so the next request fails with `messages.{i}.content.{j}.thinking.signature: Field required`. Thinking blocks can't be authored by hand. Keep the one from the response.

**Comment 2.** The `continue` discards `redacted_thinking` blocks. Dropping a block from a run of blocks, editing one or changing their order produces: "`thinking` or `redacted_thinking` blocks in the latest assistant message cannot be modified. These blocks must remain as they were in the original response." Despite the word `latest`, the altered block can be in any assistant turn, so saved older turns need fixing too.

**Comment 3.** Check how the signature is stored. One that is truncated, changed or empty returns "Invalid `signature` in `thinking` block". If this path streams, assemble the message with the SDK's helper, which keeps the `signature_delta` event.

All three failures are 400 `invalid_request_error` responses. The suggested replacement returns the turn exactly as it arrived:

```python
def save_turn(content):
    return content
```